**Sharing a Claude Code plugin marketplace with a project**

When a plugin marketplace should be shared with a project, its declaration belongs in project settings. Claude Code declares a new marketplace in `user` settings unless told otherwise, so pass `--scope project` to the add command. The third accepted scope value is `local`.

```bash
claude plugin marketplace add your-org/your-marketplace --scope project
```

Claude Code confirms with `Successfully added marketplace: your-marketplace (declared in project settings)`, taking `your-marketplace` from the `name` that the marketplace's manifest defines.